Halfway through a long debugging conversation with Claude in Slack, a backend developer asked his Owner to add a plugin and a connection to a new service. He replied in the same thread, and the plugin seemed to be missing.

That behavior is expected in Claude Tag, available on Team and Enterprise plans. A running thread keeps the skills, plugins, and custom instructions it began with, so the new plugin isn't part of that conversation. Connections, which are Claude Tag's own sign-ins to tools, work differently. Connections and domain rules apply on every request, so a connection added mid-thread works if you name the service. The developer can keep going in the old thread by mentioning the new service by name.

To see the plugin, he starts a new top-level thread. The same test applies after any Claude Tag configuration change.